**The `error_max_budget_usd` result subtype**

On a Claude Agent SDK result message whose subtype is `error_max_budget_usd`, the `usage` field reports less than the call spent, because it leaves out the response that crossed the budget. Two other fields on the same result do include that response: `total_cost_usd`, the cumulative cost estimate, and `modelUsage`, the per-model breakdown (named `model_usage` in Python). Read either of those for this subtype. The dollar amounts they hold are computed on the client and are not authoritative billing data.